**Grouping `tool_result` blocks for parallel tool use**

A `tool_result` block returns a tool's output to Claude in the Claude API. How these blocks are arranged in the message history affects parallel tool use, in which Claude makes several tool calls together. Multiple `tool_result` blocks belong in ONE user message and should not be spread out one per turn. When Claude calls tools sequentially although parallel calls would be better, this formatting of the message history is the likely cause.